**Q: A skill's instructions mention `scripts/extract.py`. Relative to what? And do I need to save another path in my skill record for that?**

It's relative to the skill's base directory, and you don't need an extra field. In an Agent Skills client, each record stores `location`, the absolute path to the `SKILL.md` file. The base directory is the parent directory of that path, so you can derive it whenever it's needed.

```
location:        /home/user/.agents/skills/pdf-processing/SKILL.md
base directory:  /home/user/.agents/skills/pdf-processing/
resolved path:   /home/user/.agents/skills/pdf-processing/scripts/extract.py
```

The client uses the base directory later for two jobs: resolving relative paths like this one and enumerating the resources bundled with the skill.